**Does registering a bucket turn on Access Transparency?**

*We offer EFS to customers, and I registered our bucket yesterday. That starts the record of Anthropic staff accessing our data, doesn't it?*

Registering a bucket alone doesn't turn it on. The record you mean is Access Transparency, available through the Compliance API. For platforms offering Enterprise Frontier Safeguards (EFS), these actions turn it on for a workspace:

- Turning on EFS, in a new or existing workspace.
- Turning off Anthropic Human Review, in a new or existing workspace.
- Attaching a bucket or a customer-managed key.

Anthropic can refuse either attachment while Human Review is on. These triggers apply in the organization that carries your customers' traffic, on Claude Platform, Claude Platform on AWS, and Claude Models on Google Cloud (Anthropic managed).